PKCE in Claude Platform OAuth (beta) adds two parameters to the pushed authorization request (PAR): `code_challenge` and `code_challenge_method`. The app starts from a `code_verifier` between 43 and 128 characters long and derives the challenge from it:

```
code_challenge = BASE64URL(SHA256(code_verifier))
code_challenge_method = S256
```

The encoded challenge must carry no padding. The `code_verifier` itself is sent later, when the app exchanges the authorization code at the token endpoint.